**Q: Paging through Zoom Contact Center historical analytics, I keep getting the first page again. Fix?**

When `next_page_token` loops over the same records in historical analytics endpoints, the Contact Center reference in the Zoom plugin (a partner-built Claude plugin in Anthropic's knowledge-work-plugins repository) recommends three measures. First, keep all filter parameters stable while paging. Second, use the token exactly as it was returned, and do not change sort or filter inputs mid-stream. Third, add duplicate-page detection and stop conditions in your client code. The reference lists this looping problem among the most common recent Developer Forum asks for Zoom Contact Center integrations.